**Nine deprecated endpoints under one path**

Nine endpoints in the Claude API reference share the prefix `/v1/organizations/tunnels`, and none of them is free of the Deprecated label. The count splits five to four: five cover tunnels and their tokens (list, get, archive, reveal token, rotate token), while four cover a tunnel's certificates (create, list, get, archive). A developer who finds this prefix in existing code is looking at the group that the reference titles MCP Tunnels and documents among its beta organization endpoints.